**My `PreToolUse` prompt hook blocks the tool call fine, but then Claude Code ends the whole turn. How do I get Claude to try something else instead?**

Ending the turn is the default. When a prompt hook on `PreToolUse` returns `ok: false`, the tool call is denied, the turn ends, and the deny reason shows in the chat as a warning line. Add `continueOnBlock: true` to change that:

```json
{
  "type": "prompt",
  "prompt": "Block any Bash command that reads `.env` files",
  "continueOnBlock": true
}
```

The call is still denied, but the reason now goes to Claude as the tool error, so it can adjust its approach and continue. This is equivalent to a command hook returning `permissionDecision: "deny"`. The field's default value is `false`.